Suppose an end customer picked the wrong Anthropic organization when linking their Claude Platform user profile. Since a profile can be linked to just one organization, an admin or owner of the organization they picked must first unlink it in the Verification Portal under **Linked accounts**. Your platform follows up with a newly created enrollment link. An attempt made before the unlinking is refused with **This partner profile is already linked to a different organization**.